Owning the bucket doesn't turn it into a permanent archive of encrypted request content. On Claude Platform, and likewise on Claude Models on Google Cloud (Anthropic managed), the Sealed Safety Data (encrypted prompts, responses, and model reasoning) that Enterprise Frontier Safeguards writes there stays only a limited number of days, at most 28, after the customer sends the request. EFS, a beta feature, calls this span the retention period. Old versions and some objects in Amazon S3 on Claude Platform outlast it, and in Google Cloud Storage permanent removal comes at least a day after deletion.